**Portfolio cross-check in `subpoena-triage`**

The portfolio cross-check is Step 3 of the `subpoena-triage` skill in the litigation-legal plugin of Anthropic's claude-for-legal repository, where a new subpoena is compared with the company's existing matters. For a third-party subpoena whose caption is not recognized, Claude is told to capture the parties and log it as a standalone inbound item. For multiple subpoenas arising from the same case, Claude flags coordinated issuance, because a single response strategy may apply to them.